A wholesale florist worries that an assistant working in her customer database could erase records or make changes beyond what she is allowed to make herself. The `crm-autopilot` skill in Anthropic's small-business plugin, which reaches Salesforce through the Headless 360 server, separates looking from changing.

For any read, the skill tells Claude to call `dispatch_readonly`. The other tool, `dispatch`, is reserved for the one write the owner has approved. When `dispatch` runs, it acts as the signed-in user and carries that user's access, so a field the florist cannot edit in Salesforce cannot be edited through the skill either. On her first worry, Headless 360 offers no delete operation at all.